After an experiment in a separate working copy of her repository, Nadia tells Claude Code to clean up and go back to her main folder. Claude stops to ask before deleting anything, and she remembers that two commits there were never pushed.

The tool at work is `ExitWorktree`. It exits a worktree session, keeps or removes the git worktree, and returns to the original directory. In Manual mode on Claude Code v2.1.327 or later, it asks before removing a worktree that has unpushed commits or files that `git status` lists, which is why Nadia got the prompt. She can keep the worktree until those commits are pushed. The tool is not available to subagents that already run in their own working directory, such as a subagent configured with `isolation: worktree`.